A contact email address is requested during activation of Claude Models on Google Cloud (Anthropic managed), the Claude API that Anthropic runs and you reach through a Google Cloud project. Anthropic sends setup and service notices to it. The address has a second use that applies only if the organization enables HIPAA readiness: Anthropic then records it together with the organization's acceptance of the Business Associate Agreement (BAA).